**Design Note: A Tool Executor for a Claude Application**

**Purpose.** This note describes the server component that handles tool calls for an application using the Claude API. A tool call is a request from Claude, delivered as a tool use block, for the application to run one of its functions.

**Place in the workflow.** Tool use runs in five steps. The user asks something that needs a tool, Claude replies with a tool use block, the application executes the function, the application sends a follow-up request with the tool result, and Claude produces the final answer from the tool output. The executor owns the third step and prepares the material for the fourth.

**Decision 1: accept more than one call per response.** Claude can request multiple tool calls in a single response. A question like "What's 10 + 10 and what's 30 + 30?" might produce two separate calculator blocks. The executor therefore handles every tool use block in the response rather than assuming there is exactly one.

**Decision 2: track work by ID.** Each tool use block has a unique ID, and the executor copies it into the `tool_use_id` field of the corresponding tool result block. Claude uses these IDs to match results to requests even when the order differs, so the executor does not need to sort results into request order.

**Decision 3: record failure per call.** Every tool result block has its own `is_error` field. The executor sets it to true for a call whose function hit an error during execution and to false for a call that ran without error. With two calculator calls, one result can be flagged as an error while the other is not.